`fromEnv()` and `builder()` are the two ways to create any platform `Backend` in the Anthropic Java SDK, a `Backend` being the class that connects the client to a cloud platform. Both are offered by `VertexBackend`, `BedrockMantleBackend`, `BedrockBackend` and `FoundryBackend`, and by `AwsBackend` and `GoogleCloudBackend`, which are in beta. The finished backend goes to `.backend()` on `AnthropicOkHttpClient.builder()`:

```java
AnthropicClient client = AnthropicOkHttpClient.builder()
    .backend(FoundryBackend.fromEnv())
    .build();
```